**Finding out why thousands of calls failed**

Leila, on call for a weather-data MCP server, has been grepping logs by hand to learn what went wrong during a stress run. She wants the failure reasons already counted.

The summary of an MCP Inspector load test does this tallying. `errorMessages` groups thrown messages by frequency. It keeps the first ten distinct messages and counts any others under `(other)`. `toolErrorMessages` does the same for results marked `isError`, where the tool ran and reported a failure. It uses the first text block of each result, cut to 200 characters, so a run in which every call returned `rate limited` says so.

```json
{
  "errorMessages": [{ "message": "Request timed out", "count": 23 }],
  "toolErrorMessages": []
}
```

An `(other)` entry tells Leila that more than ten distinct messages occurred.